**Q: My app using the Zoom RTMS SDK crashes with a segmentation fault. I suspect my old Node install is to blame. Is that plausible?**

Yes. The RTMS troubleshooting guide in the partner-built Zoom plugin, published in Anthropic's knowledge-work-plugins repository, attributes this crash to Node.js versions below 20.3.0. Check your version first. If it is too old, upgrade with nvm (the guide installs Node.js 24), clear the npm cache, delete `node_modules` and `package-lock.json`, and reinstall:

```bash
# Check version
node --version

# Upgrade with nvm
nvm install 24
nvm use 24

# Clear cache and reinstall
npm cache clean --force
rm -rf node_modules package-lock.json
npm install
```